**Found a running async call at compaction time. What do I send next?**

My message thread on the Claude API returned a `compaction` block with a good summary, but one async call's latest `tool_result` says `status: "running"`. I usually start a new thread from the block.

*Answer:* Skip the new thread for now. Send the full conversation without `thread`: the earlier messages first, then the block after them, still with the `compact_20260112` edit and the `compact-2026-01-12` beta header. Carry on without `thread` until a later `compaction` block has a summary and no call is running at it. From that block, send a create request whose first message is an `assistant` message containing only the block, and continue the new thread from its first response `id`.